**Q: As the host I can't switch off the message telling participants that Tracy is an AI, can I?**

That's right, you can't. With Tracy AI Interviewer, Qode's AI interviewer plugin in the Claude marketplace, every invitation and every interview starts with a fixed notice that the participant is speaking with an AI. The host, meaning the person who sets up the interview and invites participants, cannot remove it. You can review and edit the interview questions in the chat before saving, but the AI notice is fixed. It appears at the start of the invitation and again at the start of the interview itself.